A legal project manager needs to know how much of a litigation matter's budget has been spent before she updates the lead partner. Foundation Scoping, available through the Litera connector for Claude, handles budget questions. It lets her find budgets and review their summaries, details, categories, and spend against budget. It also lets her look up clients, matters, and scoping codes. She can ask Claude to find the matter's budget, then ask for its summary and its spend against budget. Foundation Scoping requires the matching Litera Foundation product, and the connector is for current Litera customers whose tenant administrator has enabled it and granted entitlements.